**The grouped transcript is nice, but I want the raw JSON in the order the server produced it. Does the Managed Agents Console show that? What about streamed chunks?**

Yes. Open the session in the Claude Managed Agents session viewer (Developers and Admins only), press `d` for the Inspector side panel, and pick the **Events** tab. It lists raw events in server order, with the JSON for each event. It also has a **Deltas** view, with one condition: it covers messages that streamed while the page was open.

The neighboring **Session** tab handles the summary side. It shows the session's details, its metadata, and a chart of cumulative cost against the session's budget.